Rosa sells commercial kitchen equipment and writes all day: a follow-up note in the morning, an offer for a restaurant group after lunch, a social post before she leaves. Her company has written rules for tone and wording, and she wants them applied to each of these routine drafts.

In the Brand Voice plugin from the Claude marketplace, the `brand-voice-enforcement` skill handles this job. It applies brand guidelines to content creation. The skill's description says it should be used when the user asks to "write an email", "draft a proposal", "create a pitch deck" or "write a LinkedIn post", among other requests. Rosa's follow-up note, offer and post match those kinds of request. The skill is one of three in Brand Voice, alongside `discover-brand` and `guideline-generation`.